Virtual background, abbreviated "Virtual BG" in the compatibility table of the Zoom plugin's Video SDK web reference (anthropics/knowledge-work-plugins), is supported on Chrome 80+, Firefox 90+ and Edge 80+. Safari does not support it, a point that the reference repeats in its Safari notes. The Firefox minimum of 90+ is higher than the 75+ that the table lists for video and audio.